Five of the seven tool names with the `platform_workflows_` prefix continue with "get": `platform_workflows_get_workflow`, `platform_workflows_get_connectors`, `platform_workflows_get_examples`, `platform_workflows_get_step_definitions` and `platform_workflows_get_trigger_definitions`. The two that break the pattern are `platform_workflows_validate_workflow` and `platform_workflows_workflow_execute_step`. All seven come with Elastic Cloud Serverless, a Claude marketplace plugin whose listing says that users can orchestrate workflows through Claude.